Picture a two-column table: on one side a user message asking Claude to summarize a long text, on the other the tokenization, embeddings and context work completed for that message. The first request to the Claude API still does the full preprocessing, but its results go into this table rather than being thrown out. A later request containing the same message can then reuse them. Storing and looking up work this way is how prompt caching operates.